**Q: Two sessions, both untouched for ten days. One still has all its files, the other has only the repos. Why the difference? This is self-hosted Claude Managed Agents on Docker Compose.**

A: Check whether the first session has a tool call pending. A session that is waiting for your client or a worker to answer a tool call keeps its volume for as long as it waits. A session that is idle with no tool call waiting has its volume removed 7 days after its last turn, which fits your second session. A session can continue without its volume, but it gets new clones of its repositories and none of its other files. `CMA_SANDBOX_WORKSPACE_KEEP` in `.env` sets how long an idle session keeps its volume.